Henrik copied a few lines of sample code for styled text and is about to save them as a file of their own, expecting Claude Code to display the result.

The samples in the interface gallery for Claude Code mods are snippets, not whole mods. Each is the code for one element and anything nested inside it, so it needs a small mod around it. In a mod whose `/gallery` command opens a pane, he edits the `ui.render` handler in `register.js` and pastes the sample right after the `return` keyword, replacing the element there:

```javascript
on('ui.render', { component: 'Pane' }, async ($, e, next) => {
  if (e.requestId !== 'gallery') return next(e)
  const { Text } = $.ui.resolve(e)
  return Text({ bold: true, children: ['bold'] })
})
```

He saves the file and runs `/gallery` again to see the new sample.